**The `jwks` object in a federation issuer**

`jwks` is a nested object in the example response of the Claude API's Get Federation Issuer endpoint, which returns a registered external OIDC identity provider. In that example its `type` is `"discovery"`, and it has two more fields, `ca_cert_pem` and `discovery_base`, both shown with placeholder strings:

```json
"jwks": {
  "type": "discovery",
  "ca_cert_pem": "ca_cert_pem",
  "discovery_base": "discovery_base"
}
```